**The Claude Desktop data folder on macOS and Windows**

The Claude Desktop data folder, one place where the Code tab stores data, is `~/Library/Application Support/Claude` on macOS. Windows has several candidates, and administrators should check all of them, since Claude Desktop can leave an older copy behind when it moves its data:

- `%APPDATA%\Claude`
- `%LOCALAPPDATA%\Claude-Data`, including the folders inside it
- For the installer downloaded from Anthropic: `LocalCache\Roaming\Claude` and `LocalCache\Local\Claude-Data` in `%LOCALAPPDATA%\Packages\Claude_pzs8sxrjxfjjc`
- For the Microsoft Store: those same two subfolders in `%LOCALAPPDATA%\Packages\AnthropicPBC.Claude_fnn82j28hfe8t`